Fatima runs the backend of a recipe app that calls the Claude API, and she wants one logging function that records exactly what went wrong in a failed request, whatever kind of exception was thrown.

A Claude API error body has `error.type`, `error.message` and `error.details`, and `error.details.error_code` names the specific failure. Under the rules the Claude SDKs share, set out in the CLAUDE.md file of `anthropic-sdk-typescript`, every error for an API response exposes all four, whichever class it is. Fatima can write a single handler and need not branch on the class first.

In the TypeScript SDK, an API failure is an `APIError` or a subclass. `APIError` has members for the properties every error body shares, which are `null` when the body lacks one. With error codes it also has `errorCode` and `details`, and the class for a code narrows those two.